Email invitations to a Claude artifact, a beta feature on Pro, Max, Ultra, Team, and Enterprise plans, give a specific person access through their email address. An invitation that is still pending expires after 30 days, while one that has been accepted has no expiry. Each artifact allows up to 50 invited people from outside your organization, and that count includes pending invitations as well as accepted ones. The invitation email is written in English.